`design_project_viewed` is a retired activity type of the Compliance API. While active, it recorded that a Claude Design project's content was read, with the reader as the activity's `actor`. Project content reads are no longer recorded, so new reads produce no such activity. Code that parses `GET /v1/compliance/activities` should still expect the type, because events for reads that occurred while it was active may continue to appear in feeds.